**What a Member must show before earning merge rights in MCP**

Merge rights in the Model Context Protocol (MCP) project call for more than time served. After 6 months or more as a Member, with contributions that stayed steady and high in quality, a candidate must have led in working groups or significant initiatives and shown they can put MCP ahead of their employer or organization. They must deeply understand MCP's vision, roadmap and design principles, grasp how their area influences real-world AI integration and model interaction patterns, and finish security and governance onboarding. These are the criteria for Maintainer in SEP-2148, the MCP Contributor Ladder, a Final process proposal from 2026-01-15.